**What the Data retention form asks for when enabling EFS**

*New admin here. I was told to enable Enterprise Frontier Safeguards (EFS) on an existing workspace in the Claude Console. What do I pick, and is a key mandatory?*

Open the workspace's **Data retention** page. Select **Enterprise Frontier Safeguards**, choose your bucket for both storage settings, and add your key only if you use one. Then save. Should the page ask about your end users, give the answer you would give when creating an EFS workspace.

Before saving, know that this permanently turns on Access Transparency, the Compliance API record of Anthropic personnel's access to your data, for that workspace. The steps don't work for the Default Workspace or Legacy ZDR workspaces, and workspaces linked to one customer follow separate rules.